How long does a Claude Platform vendor have to split one model's traffic between approved and unapproved customers for zero data retention (ZDR)? If Anthropic named a later date for that specific model, the vendor has until that date. Getting ZDR on the model earlier requires accepting the Platform Zero Data Retention terms. The extra time belongs to that one model alone: a vendor that also uses other models under those terms separates their traffic first and accepts afterward.